Rafael maintains a Go service and keeps finding that Claude Code ends its turn while the build still fails. He had written a check for this as a plain order, "Carry on if the build is broken", yet Claude sometimes stopped anyway, and he typed "keep going" by hand.

His check is a `prompt` hook, a hook written as text that gets judged, attached to the Stop event. The matching event for subagents is SubagentStop. Claude Code 2.1.294 (October 8, 2026) improved how `prompt` hooks on Stop and SubagentStop are judged when they are written as instructions, so Claude is less likely to stop early. The change made early stops less likely and did not rule them out. Rafael can keep his wording and confirm that he has 2.1.294 or later:

```bash
claude --version
```